The conversation transcript stores the tool result when Claude calls an MCP App tool. In the supersession pattern, which keeps only the newest widget copy active, the server places its election key in that result's `structuredContent`, the typed JSON payload slot of an MCP tool result. The server-minted key is therefore written into the transcript at the time of the tool call.